Claude in Chrome, the browser extension Anthropic began piloting in August 2025, launched with permissions that let users control what Claude could access and do, namely site-level permissions and action confirmations. Anthropic said at the time that it would develop more sophisticated permission controls. Their design was to be based on what the pilot taught the company about how users want to work with Claude in their browsers.